An accounts receivable lead wants Claude to look up invoices, but the billing host also serves payroll and refund endpoints. The administrator setting this up wants the key to accompany invoice requests only.

A Claude Tag bundle credential, the secret that Agent Proxy adds to Claude's requests to listed hosts, can be limited to certain paths. When adding it through the Claude Tag API (beta, Claude Enterprise plan) with `POST /v1/organizations/claude_tag/bundles/$BUNDLE_ID/credentials`, he includes `path_prefixes` in the heredoc body:

```json
{
  "display_name": "Billing API",
  "allowed_hosts": ["billing.example.com"],
  "path_prefixes": ["/v1/invoices/"],
  "auth": {
    "type": "bearer",
    "headers": [
      {"name": "Authorization", "value": "Bearer $BILLING_API_KEY"}
    ]
  }
}
```

He should still give the key only the access that Claude needs, since anyone who can work with Claude where the bundle applies can have Claude use it.